**Editing a skill's files outside the app**

Someone with access to a device can modify a saved skill's or plugin's files where they are stored, without going through the app. Such direct changes on disk receive no review, so an earlier **Pass** says nothing about the modified content. This is one of the stated limits of skill scanning, the Claude Desktop on third-party (3P) feature that checks the skills and plugins users add.